A small business owner should decide when a social post goes live and should keep the ability to cancel or change it beforehand. To preserve that control, Claude is instructed to stop at staging: it prepares the post in a schedule and does not publish it. This "staged, never published" rule comes from the social-content-engine skill, one of the skills in the Small Business plugin that Anthropic keeps in its anthropics/knowledge-work-plugins GitHub repository.